**Q: I'm writing the response parser for our Snowflake SQL API client. How do the failed and still-running bodies differ from a successful one?**

The snowflake-api skill's reference in Anthropic's claude-tag-plugins repository covers both for the Snowflake SQL API v2. A failure, status `422`, arrives in the same envelope as a success, with three differences your parser must handle: there is no `data`, the error is carried in `code`, `sqlState` and `message`, and `resultSetMetaData` may be missing.

A `202`, meaning the statement is still executing, has `code: "333334"`, a `statementStatusUrl`, a `statementHandle`, and a `message` along the lines of "Asynchronous execution in progress." The handle is what you pass to `GET /api/v2/statements/{handle}` when polling.